**What a turn-scoped system message costs after its turn**

A turn-scoped system message is a kind of mid-conversation system message (a `role: "system"` entry in `messages`) in the Claude Messages API. It renders for a single turn and costs nothing afterward. This suits a reminder that the application repeats after every batch of tool results, for example "request independent reads together." Only the newest copy reaches the model, and the application does not need to delete older copies from the history.